Full cleanup of the riv2025-long-horizon-coding-agent-demo infrastructure removes everything, and the infrastructure README of this archived Anthropic repository warns: "This deletes all data!" It has three steps. First, the EFS file system is backed up if needed. Second, the AWS CDK stack is destroyed. Third, manual cleanup follows if needed, which means emptying the ECR image repository and deleting EFS by hand if it has the RETAIN policy.

```bash
# 1. Backup EFS if needed
aws backup start-backup-job \
  --backup-vault-name <VaultName> \
  --resource-arn <EfsArn>

# 2. Destroy stack
cdk destroy
```